# A conversation about unreachable projects

Priya had written a nightly job that sets project tags, the cost labels that a Claude Enterprise organization puts on claude.ai projects. It used the Admin API for project tags, a beta for eligible Claude Enterprise organizations. Eleven of her requests had come back with a `404` error, and she asked Tom to look at the list.

"These four came from the subsidiary's spreadsheet," Tom said. "They have their own Claude organization. The project tag endpoints return `404` for a project that belongs to another organization, so your job can't read or tag them."

"And these three?"

"Deleted last quarter. A deleted project gives the same error."

Priya pointed at two more. "I know those exist. I thought an Admin API key reached even private projects."

"It does read and set tags on private projects. These two are protected with trusted devices, which is a separate case. The endpoints answer `404` for them, so neither reading nor setting tags works through this API."

"Nobody on the team remembers making the tenth one."

"claude.ai may have made it. Projects that claude.ai creates for one of its own features are out of reach too, and the request fails with `404`."

That left a single ID that matched none of those explanations. Priya wondered whether it pointed to a bug in her job.

"Not necessarily," Tom said. "Those are the known cases, but they aren't a complete list, and other projects can return `404`. I'd check the ID first. For a classic project the endpoints want the `claude_proj_` ID, which differs from the one in the claude.ai URL."

Priya changed the job so that a `404` records the project ID as unreachable, with the cause left open, and moves on to the next project.